**Our MCP proposal is half-baked, but we'd love to hear whether Core Maintainers think we're headed the right way. Is there any way to get early feedback?**

Yes, through a pre-review. In the Model Context Protocol (MCP) process, a working group lead or a Core Maintainer can request a pre-review to discuss a proposal's direction, its dependencies and any major concerns before the proposal is complete. If you aren't in either role, the request needs to come from someone who is.

Keep its limits in mind. A pre-review gives authors feedback, but it does not approve the proposal and it does not reserve a place in a specification release.